**We're on Anthropic's older zero data retention setup. My understanding is that each request gets screened on its own, rather than as part of a pattern. Is that right?**

Yes. In its November 23, 2026 announcement of Enterprise Frontier Safeguards (EFS), Anthropic says that customers on legacy zero data retention (ZDR) are protected by Claude's classifiers. These are real-time safeguards that screen individual requests to assess whether they might cause harm. Anthropic also points out the limit of per-request screening: sophisticated attacks generally occur across multiple queries, and any single request might look harmless when viewed in isolation.